**Q: Our website privacy policy is up to date, so there's nothing else for a policy-monitor sweep to look at, is there?**

There is more. The policy-monitor skill in Anthropic's privacy-legal plugin (anthropics/claude-for-legal) teaches that the website privacy policy is only one surface on which a company makes privacy commitments.

According to the skill, binding commitments also live in at least four more places that regulators actively scrutinize for inconsistencies. These are cookie consent banners and the consent management platforms (CMPs) behind them, app store privacy labels, in-product consent flows, and sector-specific notices. Its instruction is to sweep all of them, in its words, "Sweep the surfaces, not just the document."